Take a command-line tool that starts a Claude login and then polls the developer's server until a result shows up. That design is unsafe, because another person could end up signed in as the tool's user. The same holds for desktop and mobile apps that wait on a sign-in. Developers building on Sign in with Claude (beta) shouldn't let such apps obtain the sign-in's result from the back end, whether by polling or by another method.